**Two different "not shown" strings in my export: what separates them?**

They mark non-text content at two levels of a Claude Compliance API local session transcript (a session from a user's machine, Claude Enterprise only).

At the block level, an image, a PDF, or another binary or structured block is swapped for a `text` block reading `[<block type> content not shown]`. An image, for instance, becomes `[image content not shown]`, and that block has `truncated` set to `true`.

Inside a tool result, the non-text items are collapsed into a single `[N non-text item(s) not shown]` entry. There the `truncated: true` flag sits on the tool result block.

In both cases the transcript doesn't return the original content.